# The session details panel in Claude Desktop's Code tab

Claude Code runs inside the Claude Desktop app as the **Code** tab, where each conversation is called a session. Beside a session's chat is the session details panel, a group of cards that report where the session is running, what it has changed, and what it is running now. The panel appears only after a session has started, and only while the chat is wide enough to fit it.

One card is **Environment**. In a local session, meaning one that runs on your own machine, this card may show **Instructions** and **Memory**. When it does, you can read and edit the folder's `CLAUDE.md` and the auto memory stored on your computer. Click either entry, or open **Edit environment** for a saved local environment. This needs Claude Desktop v18.19841.0 or later and a Pro, Max, Ultra, Team, or Enterprise plan.

A project with no instructions doesn't have to begin from a blank page. When **Instructions** is empty, click **Draft for me**, and Claude proposes instructions based on the files in the folder.

The buttons that toggle the panel call it the session rail. **Hide session rail** and **Show session rail** are in the session's title bar, or under **View options** in that bar's **⋯** menu. If the title bar has an **Activity panel** button instead, use that. The panel may vanish when a mod's backdrop shows, and clicking **Show session rail** or **Activity panel** restores it.